A site quality coordinator keeps the plant's running list of open defects and investigations. She worries that a multi-step run ending in a hunt for a new vendor will add duplicate entries or mix purchasing material into her dashboard.

In the `supplier-escape-to-alternate-source` chain of the Claude for Manufacturing plugin, the Quality side is the Quality Register. The nonconformance report step is `ncr-writeup` and the 8D corrective action step is `root-cause-capa`. Each of those two skills writes its own row and updates the site's register dashboard per `shared/live-dashboard.md`, including the supplier-caused flag, which marks a defect as traced to a vendor. The chain adds no third write. The Supply Chain page, which holds the sourcing package, stays a page offered in the conversation and is never part of the register.